# Ask Claude in the Claude for Government admin portal

The admin portal of Claude for Government includes a panel called Ask Claude. It is meant for administrators, such as organization owners and tenant administrators, who have questions about the product or about their own deployment. An owner might ask what a particular setting does, or which members are close to a usage limit.

Claude's access in this panel is read-only. It can look at parts of the deployment to answer a question, but it can't change anything.

Answers draw on two sources: Anthropic's documentation and the deployment's own data. Whoever the administrator is, three pieces of context accompany every question: the administrator's role, the name of the organization that is currently open in the portal, and that organization's saved settings. Claude reads further data about the open organization, such as its members, seats, and limits, only when a question calls for it.

Questions asked in the panel don't use the organization's credits, so an administrator can ask several follow-ups without drawing down the balance.

To open the panel, click the **Ask Claude** button, which sits at the top of both the organization admin view and the tenant view. Two situations go to the agency's Anthropic representative. The first is an administrator who doesn't see the button. The second is an agency that wants Ask Claude turned off.